Resuming a host-saved session is a Claude Desktop feature for Amazon Bedrock. It lets a user pick up a Claude Code session that is saved on an SSH host and continue it in Claude Desktop. The host must run Linux or macOS, and Claude Desktop must be version 6.28899.6 or later. The device, the host and the saved session must all use Amazon Bedrock. Users reach the feature with the `/resume` command.